**`sensitivity_labels` still arrives when `content` is `not_sent` (Inference hooks)**

`sensitivity_labels` doesn't depend on whether `content` holds the file. Both objects belong to the file frame, the upload request that Inference hooks sends to a Claude Enterprise organization's AI security server (file checks are in beta). The server can therefore decide an upload from Microsoft Purview labels alone. Whenever `content.type` is `not_sent`, it decides from the rest of the frame by its own policy. A frame can carry this pair:

```json
{
  "sensitivity_labels": {"type": "found", "labels": []},
  "content": {"type": "not_sent", "reason": "not_enabled"}
}
```